`for _ in range(max_requests):` bounds this Python loop, which continues Claude Messages API turns paused with `pause_turn` when server tools hit their iteration limit. Every request sends the same `tools` and the current `container_id`, which starts as `None`. A pause appends the assistant content and records the container ID if one exists. Requests with Resumable Messages (beta) need the resumption token instead.

```python
def handle_server_tool_conversation(client, user_query, tools, max_requests=5):
    messages = [{"role": "user", "content": user_query}]
    container_id = None

    for _ in range(max_requests):
        response = client.messages.create(
            model="claude-opus-5-6",
            max_tokens=4096,
            messages=messages,
            tools=tools,
            container=container_id,
        )
        if response.stop_reason != "pause_turn":
            return response
        messages.append({"role": "assistant", "content": response.content})
        if response.container:
            container_id = response.container.id

    return response
```